A youth sailing coach would like an animated boat for the club's Slack but has no artwork to supply: the hull, mast, sail and sun all have to be drawn from nothing.

For graphics made from scratch, the slack-gif-creator skill in Anthropic's anthropics/skills repository uses ImageDraw primitives, the basic shape-drawing calls of the PIL imaging library. There are four: `draw.ellipse` for circles and ovals, `draw.polygon` for stars, triangles and any polygon, `draw.line` for lines, and `draw.rectangle` for rectangles. They take `fill`, `outline` and `width` arguments, though the line example uses only `fill` and `width`.

```python
from PIL import ImageDraw

draw = ImageDraw.Draw(frame)
draw.ellipse([x1, y1, x2, y2], fill=(r, g, b), outline=(r, g, b), width=3)
points = [(x1, y1), (x2, y2), (x3, y3), ...]
draw.polygon(points, fill=(r, g, b), outline=(r, g, b), width=3)
draw.line([(x1, y1), (x2, y2)], fill=(r, g, b), width=5)
draw.rectangle([x1, y1, x2, y2], fill=(r, g, b), outline=(r, g, b), width=3)
```

The sun suits an ellipse, the sail a triangular polygon and the mast a line.